**Q: A colleague told me that Morningstar Credit Analytics on Claude has portfolio tools and some kind of explorer search as well. Can you confirm that and give me the exact names?**

Your colleague is correct. The tool list for the Morningstar Credit Analytics connector in the Claude marketplace has three explorer tools: explorer_filters_get, explorer_filter_options_get and explorer_search. Note that the first name has the plural "filters" and the second has the singular "filter." Four portfolio tools are listed too: Portfolios, PortfolioIntelligenceData, PortfolioIntelligenceUi and Morningstar-portfolio-analysis-tool, the last written with hyphens. Portfolio strategy is one of the uses Morningstar says the connector supports, along with investment decisions and due diligence.